# Letter to a new teammate who will maintain our Claude Enterprise MCP tunnel

Welcome aboard. The request you'll see most often is "please put our MCP server on the tunnel," so here is what that involves.

You don't need a second tunnel. The running one serves more servers when two things happen: we add a route to the tunnel stack, and someone with the Owner or Primary Owner role adds a custom connector in claude.ai. When a route is already there, the connector is the only missing piece.

A route maps a name to an internal server in one line:

```yaml
wiki: http://wiki-mcp.example.corp:8080
```

Names are limited to lowercase letters, digits, and hyphens. The URL is `scheme://host:port` and stops at the port, so leave any path off.

Be selective about what you route. Every path on that host and port becomes reachable by Claude and by any process that can reach the proxy. Accept only MCP servers that require OAuth, along with their authorization server if sign-in depends on it.

Count the routes as well. The stack must have at least one. Past 100, the tunnel client can't connect, and all of its routes stop working, old ones included.

The work itself has four steps, and you repeat them on every cluster or host that runs the stack:

1. Check the proxy's server certificate.
2. Map the name to the server.
3. Check the proxy settings.
4. Apply the change to the running stack.

Where Argo CD manages the stack, switch automated sync off while you do these.

Before touching a tunnel you inherited, open its page in claude.ai. A **Beta** badge, **Beta token**, or the absence of a **Connect tokens** section means it's a research preview tunnel, and you should read the guidance on upgrading from research preview first.